**Questions and Answers: People in DXC's Claude-Powered Workers' Compensation Work**

DXC Technology, which runs core insurance systems, built a Smart App (a purpose-built agent for one job) on Claude to calculate pre-injury average weekly earnings, the number that determines an injured worker's pay during recovery. The answers below come from Anthropic's DXC customer story and the DXC executive it quotes, Bill Pieroni.

**Did the app do the whole job alone?**
It did not. The workers' compensation Smart App was right 80% of the time on the first pass, and the other 20% of decision-making went to claims experts. The Claude model version behind this figure is not stated.

**What did the experts' work contribute beyond the individual decisions?**
Their review further trained the model.

**Who gains from a faster calculation?**
Pieroni pointed to the claimants. They are injured people who need the money and, as he put it, "can't wait for it." He said the work "is making a real difference."

**Does Pieroni frame this as a compliance project?**
He said the opposite: "It's not about compliance. It's about doing the right thing for the insured."

**What does he say about insurers' own workers?**
The industry is facing a talent crisis, and the story frames the speed that Claude brings as added capacity. Pieroni's argument is that carriers "should be clamoring to increase capacity and competency of their workers."